Reading through a setup template, a developer at a drone-mapping company sees `kms:Decrypt` in a role that Anthropic will use. She starts drafting an extra rule to stop that role from decrypting arbitrary data through direct key-service calls.

The template already restricts this. For customer-owned storage on Amazon S3 in Enterprise Frontier Safeguards (beta), where a workspace's Sealed Safety Data lives in the customer's bucket, `kms:GenerateDataKey` and `kms:Decrypt` both carry the `kms:ViaService` condition for Amazon S3 in the bucket's region. A role can encrypt and decrypt with the key only by going through Amazon S3, and calling AWS KMS itself doesn't work for those actions.

The scope is also one key: each KMS permission that the roles hold applies only to the key that the setup file creates for this bucket. She can confirm both points in the role policies before deploying.